A backend engineer at a logistics firm has connected Claude to her shipping system through an MCP server. The server code passes its tests, yet Claude keeps choosing the wrong tool or sending odd arguments. She wonders whether to dig into the transport layer.

The `build-mcp-server` skill, part of the `mcp-server-dev` plugin in the anthropics/claude-plugins-official GitHub repository, suggests a different starting point. Its tool-design reference says that tool schemas and descriptions are prompt engineering. They land directly in Claude's context, and they determine whether Claude picks the right tool with the right arguments. According to the reference, most MCP integration bugs trace back to vague descriptions or loose schemas.

So she rereads each tool's description as text written for Claude, and she checks each parameter schema for constraints it fails to express.